# Worked example: a refused repository on a runner with the Anthropic git proxy

An operator runs a Claude Code self-hosted environment, which is in public beta on Team and Enterprise plans. The runner, the process executing sessions in the company network, was started with `--use-anthropic-git-proxy`, has no `checkout` hook, and is newer than v2.1.274.

**Session A** pushes results to `web-app` and only reads `design-docs`. It starts, but `design-docs` is absent. The runner's log has a `[runner:warn] could not access context source` line saying `blocked by the git proxy`. The proxy refused with `access denied by the git proxy`, and since the repository was read-only, the runner skipped it and began with `web-app`. A runner using its own git credentials can skip in the same way when the host reports the repository not found, git has no credentials for the host, or authentication fails.

**Session B** pushes results to `design-docs` and doesn't start. The operator searches the log for the two markers of a git proxy problem, `access denied by the git proxy` and a git error with an `api.anthropic.com` address containing `/git_proxy/`, and finds the first. A refusal for a push target is never skipped.

**Session C** reads `design-docs` and has nothing else. It fails too, because skipping would leave it without a repository. A network failure, a timeout, or any other HTTP `403` would also have failed any of these starts.

**Resolution.** Read access is granted to the runner's git identity. The access check runs whenever a session starts on a runner, so Session A's next start clones `design-docs`. On a runner before v2.1.274, Session A's refusal would have failed its first start.